An internal wiki at a drone-survey firm says that new Claude Platform workspaces must use the company's bucket, but it never says where that rule is stored. A developer on the report-writing tool needs to update it and has been hunting through the Workspaces page.

The rule is the **Policy for new workspaces**, part of Enterprise Frontier Safeguards (EFS, in beta), and it sits elsewhere in the Claude Console. To reach it:

1. Open the Data retention page at `platform.claude.com/data-controls/retention`.
2. Select **Organization** at the top of the page. The same selector can switch to an individual workspace, which is the view for turning on EFS in an existing workspace.
3. Find **Policy for new workspaces**.

That spot serves for setting the policy the first time and for changing it later. An edit applies to new workspaces and leaves existing ones unchanged.